Halfway through a long Slack thread about a release, a QA engineer saves new channel guidance telling Claude to list test steps as numbered items. The next reply in that thread ignores it, and she suspects the save failed.

The timing is expected in Claude Tag. A new custom instruction, the standing guidance set for a channel, workspace or all of Slack, applies to sessions started after it is saved:

- A new thread reads it right away.
- A thread that's already running keeps the old text.
- The channel's top level picks it up on the next channel message, when Claude replaces the channel's session.

To confirm what a session is reading, she should start a new thread and ask Claude to repeat its admin instructions.